# Inheriting an MCP tunnel: working out which certificate option it uses

An engineer who takes over a Claude Enterprise MCP tunnel on Kubernetes can identify its certificate option from the Helm chart's `values.yaml`. The tunnel stack's proxy needs a server certificate from a certificate authority (CA) that the tunnel trusts, and the `certificates` block records how it gets one. Either own-certificate option replaces the block entirely, so look at which key is present.

| Key in `certificates` | Option | Keys in the named Secret |
| --- | --- | --- |
| `setupTokenSecret: tunnel-setup` | Setup token | `setup-token` |
| `caSecret: tunnel-ca` | Your own CA | `ca.crt`, `ca.key` |
| `serverCertSecret: tunnel-tls` | Your own server certificate | `tls.crt`, `tls.key` |

All three Secrets belong in the install's namespace. The setup steps call it `mcp-tunnel`, but an install that was given another name uses that name as its namespace.

The key also tells you what you have taken on.

**`setupTokenSecret`.** The setup component was the first thing to run during the install. It put the CA that it made, together with the server certificate, into the `mcp-tunnel` Secret. The CA key is open to everyone who can read Secrets in the namespace.

**`caSecret`.** Someone on your side created the CA and handed it to the setup component. The exposure is the same as above: read access to the namespace's Secrets includes the CA key.

**`serverCertSecret`.** This deployment contains neither a setup component nor a renewal job. Find out when `tls.crt` expires, because renewing it ahead of that date is now your task.